A veterinary clinic chain runs a script that swaps the add-ons Claude uses in each clinic's Slack channel. Its developer also had the script append a line such as "add-ons changed" to a text file, and that file went stale whenever a colleague ran an older copy of the script.

Claude Tag keeps a record of its own. The add-ons are plugins, loaded by a Claude Tag Bundle, which gives Claude tools in the Slack channels and workspaces that it's attached to. Changing a Bundle's plugins records an event, and that event is listed among the Claude Tag Activity Feed events. The developer can look it up there to learn what a plugin change records before deciding whether the text file is still needed. The Claude Tag API, which the script calls, is in beta and available to Claude Enterprise organizations only.